Tags with no trigger, paused tags and duplicate base tags are among the items examined when a Google Tag Manager container is audited with PaidSync's Claude marketplace plugin, Google Tag Manager Skills by PaidSync.ai. The same audit goes through every tag by vendor and type and what each one fires on. An export of the container or the live container can be the input, and the skill doing the work is gtm-container-audit.